To examine individual genes after running veloVI, the scvi-tools skill in Anthropic's bio-research plugin makes two kinds of plot for a list named `genes`. Gene dynamics appear as expression against `veloVI_latent_time`, the pseudotime derived from velocity, with points colored by cell type through scanpy's `sc.pl.scatter`. Velocity phase portraits come from the scvelo call `scv.pl.velocity(adata, var_names=genes, vkey="veloVI_velocity", colorbar=True)`.